**What Productised offers inside a conversation**

The Productised plugin, by the account of its Claude marketplace listing, brings three activities into a Claude conversation: reviewing submissions, surfacing the user's hottest leads and tracking analytics. The same listing also names what comes bundled with the plugin, stating "Custom branding, hosting, and domains included."